# Design note: three abuses of an attacker-chosen callback URL

In the MCP Events extension (SEP-3415, created 2026-10-05, Final), webhook mode lets a client name the URL that the server will POST to. The design assumes that a client may name a URL maliciously, and it closes three routes.

**Flooding a third party.** Deliveries are signed with an HMAC secret that the client provides. A victim is not deceived by forged deliveries, since they fail verification, but an attacker who registers the victim's URL with a self-chosen secret still causes every POST to land there. For that reason delivery MUST NOT begin until the endpoint's consent is established in one of four ways: a verification handshake, a match on a server-configured allowlist, earlier out-of-band verification such as confirmation in the server's dashboard, or a well-known document published by the receiver.

**Reaching internal hosts through DNS rebinding.** A hostname can point to a public address while `events/subscribe` is processed and to a private one afterwards. Checking at subscribe time alone is insufficient, so validation MUST be performed when delivering. The server resolves the hostname, compares the IP with its blocklist and connects straight to the validated IP. The original hostname travels in the `Host` header and TLS SNI.

**Reading responses back.** If error reports quoted what an endpoint returned, the server would become a response oracle for arbitrary URLs. The `lastError` field of `deliveryStatus`, the optional health object on a subscription refresh, MUST therefore be a server-generated category: `connection_refused`, `timeout`, `tls_error`, `http_4xx`, `http_5xx` or `challenge_failed`. Raw bodies, headers and status lines MUST NOT appear in it. A `CallbackEndpointError` returned synchronously from `events/subscribe` uses those same categories in `data.reason`.